**Q: New to the Claude Agent SDK for TypeScript. I pointed `--plugin-dir` at my plugin folder and nothing seems to load. Where would an error even show up?**

Look at the `system/init` message, whose TypeScript type is `SDKSystemMessage`. Version 0.3.283 of the SDK added `plugin_errors` to that type. The errors include a `path` for a `--plugin-dir` entry that did not load, which tells you which folder failed when you passed several. Have your app read `plugin_errors` when the `system/init` message arrives and log what it finds. On SDK versions before 0.3.283, the field is not part of the `SDKSystemMessage` type.